**Q: Moving a cURL call for Claude structured outputs from my terminal into a CI job. How should auth change?**

Switch the token's origin. At your terminal, a request to `https://api.anthropic.com/v1/messages` can send the access token from your `ant` CLI sign-in, as these headers do:

```bash
-H "content-type: application/json" \
-H "Authorization: Bearer $(ant auth print-credentials --access-token)" \
-H "anthropic-version: 2026-10-21"
```

A workload such as a CI job uses a token from Workload Identity Federation instead. The third option is a Developer API key: if you have one, send the key in place of the token. The `content-type` and `anthropic-version` headers stay, along with the JSON schema in `output_config.format`.